**How a Linked billing app moves from testing to live on Claude Platform**

Linked billing is a feature of Claude Platform OAuth in which a customer links their organization to your app, and Anthropic charges that organization for the Claude API requests that you bill to it. Claude Platform OAuth is a Beta Service, meaning prerelease software. Its endpoints, parameters and behavior can change during the beta, and it might not be suitable for production use.

Every new Linked billing app begins in testing. At that stage, the only people who can link an organization are the test users whom you name. Opening the app to customers takes two actions from you and one from Anthropic: you prove your domain, you publish the app, and Anthropic reviews it.

The OAuth apps page in the Claude Console reports where each app stands with one of four statuses:

| Status | Meaning |
| --- | --- |
| **Testing** | The app has not been published yet |
| **In review** | Anthropic is examining the app, or a change to it |
| **Not approved** | Anthropic examined the app or the change and did not approve it |
| **Active** | The app is live, and any eligible customer can link to it |

Two of these statuses, **In review** and **Not approved**, can describe a change to an app as well as the app itself.

One group of developers follows a shorter path. When Anthropic invoices your organization for its API usage, an arrangement called invoiced billing, your Linked billing app skips the review.